Zoom OAuth error 4732 has the message "Creating authorization code error." The OAuth error reference in the Zoom plugin for Claude says the lookup service may be down when it appears, and that ELK logs usually throw a `/lookup/v1/indexes POST 5005` Internal Server error. Its guidance offers two routes: contact the DNS lookup service provider to verify the server status, or contact Zoom for further support.